Checkpoints in Claude Code are restore points for the files Claude edits, reached through `/rewind`. They are designed for quick recovery within a session and do not replace version control. Permanent version history and collaboration still belong in a system such as Git, which you should keep using for commits, branches and long-term history.